Halfway through packaging a local server that indexes recipe files, a catering company's part-time programmer hits two gaps. He can't remember every field the package's description file accepts, and he isn't sure how to stop a crafted path from reaching files outside the recipe folder.

The build-mcpb skill, part of the mcp-server-dev plugin in anthropics/claude-plugins-official, ships two reference files that match those gaps. `references/manifest-schema.md` is the full field reference for `manifest.json`, the file that describes an MCPB bundle (a local MCP server packaged with its runtime). `references/local-security.md` covers path traversal, sandboxing and least privilege.

The skill calls the security file mandatory reading, because MCPB enforces no permissions and the server runs with full user privileges. He looks up the fields in the schema file and reads the security file for his path question.